A build engineer maintains an older machine where `claude mcp remove` hangs in one folder, printing nothing for as long as she leaves it. On a second machine, `claude mcp add --scope project` eats memory until the system kills it.

Both symptoms match Claude Code before v2.1.257 when the project's `.mcp.json` isn't a normal file. A FIFO (a named pipe) at that path left a command reading it waiting forever with no output. A symlink from `.mcp.json` to a device file such as `/dev/zero` made memory grow until the process was killed.

From v2.1.257, these commands exit with "Can't read .mcp.json: it isn't a regular file or is larger than 2097152 bytes" instead of reading the file. The repair is to put an ordinary JSON file in the project-scope format at `.mcp.json`, or delete what is there, then run the command again.